**The migration Job's log is temporary**

The migration's Job runs the database schema change for self-hosted Claude Managed Agents on Kubernetes, and its log can disappear when the Job stops retrying. For that reason, read it while `helm upgrade` is still waiting, during upgrades and rollbacks alike. With `$server` set to the name of the server's Deployment, the command is:

```bash
kubectl -n cma-server logs job/$server-migrate
```

If an upgrade failed and the log has already vanished, rerun `helm upgrade` and read the log during Helm's wait.